p99 latency, which describes the slowest 1 in 100 requests, needs many tasks to measure reliably in a Claude application. A p99 calculated from a few dozen tasks is only a hint. When a developer picks "Slowest, p99" in the `/claude-api latency-optimize` workflow and the data is that thin, the workflow still uses the choice, but it says plainly what the measurements can and can't show.